**Writing `bootstrapOidc` in an MDM profile**

`bootstrapOidc`, the Claude Desktop key (since 1.10628.0) that describes the OpenID Connect provider for bootstrap server sign-in, must be written in an MDM profile as one JSON string. Splitting it into separate values such as `bootstrapOidc.clientId` does not work. The failure is silent: the app uses the device-code sign-in instead. The text of the single string value looks like this, with placeholders:

```json
{"clientId":"<client-id>","issuer":"https://idp.example.com","scopes":"<scopes>"}
```